During code review at a property-maintenance startup, someone flagged a line that seemed to let the work-order triage agent spend two and a half thousand dollars per job. The author had meant twenty-five dollars, and the line was right.

A session budget in Claude Managed Agents (beta) states its amount as a string in cents, so "2500" is $25 and "500" would be $5. A coordinator with dynamic workflows on (runs that process work with many pieces) should get a budget, and it is passed to `sessions.create()`. In Python:

```python
session = client.beta.sessions.create(
    agent=triage_lead.id,
    environment_id=env.id,
    budget={"type": "limit",
            "max_list_cost": {"amount": "2500", "currency": "USD"}},
)
```

The opposite slip is easy too: an amount of "25" would mean twenty-five cents. On a `multiagent_20261001` coordinator, workflows are on unless `workflows` is `{"type": "disabled"}`, so the budget matters even if the config never mentions them.